**Q: What's `label_transfer.md` in Anthropic's bio-research plugin for?**

It is a reference file of the scvi-tools skill, found at `bio-research/skills/scvi-tools/references/label_transfer.md` in Anthropic's `knowledge-work-plugins` GitHub repository. Its title is "Label Transfer and Reference Mapping with scANVI", and it covers using scANVI, a model in the scvi-tools package, to transfer cell type annotations from a reference atlas to query data. The reference atlas is data whose cells are already annotated, and the query is new data that has no annotations yet. The bio-research plugin that contains the file is aimed at life science researchers and can be used with Cowork or installed directly in Claude Code.